`src/claude-code/README.md` in the GitHub repository anthropics/devcontainer-features is an auto-generated file. It documents the `claude-code` Dev Container Feature, which installs the Claude Code CLI, and it is generated from that feature's `devcontainer-feature.json`. A note at the end of the README states this and gives an instruction for extra material: "Add additional notes to a `NOTES.md`."